A status line, a short piece of text that changes from request to request, belongs at the end of the newest user turn, past the last cache breakpoint (the point up to which the prompt is cached). Anthropic's August 18, 2026 test on Claude Sonnet 5 with the 5-minute cache priced a 20-issue triage run at $0.59 USD with a 25-token line in that position and $4.24 USD with it at the front of the system prompt. Repeating the configuration later gave $0.61 USD and $4.28 USD.